**Where can an advisor be set in a `multiagent` block?**

Claude Managed Agents configures an advisor, a stronger model consulted mid-turn, inside the agent's `multiagent` block:

```
"advisor": {"type": "enabled", "model": ...}
```

That route is listed in beta for the Claude API and Claude Platform on AWS, each of which also lists the Messages API route. The third platform lists only the Messages API, also in beta, where a tool of type `advisor_20260301` goes in `tools`. That platform is Claude Models on Google Cloud (Anthropic managed).